**Our continuation code for paused turns sends a slimmed-down tool list. A colleague says that's dangerous with the advisor. Is she right?**

She is. With the Claude API advisor tool (beta `advisor-tool-2026-03-01`), a request that omits the tool returns a 400 for as long as an advisor call is pending. "Pending" covers two situations: the response ended with `pause_turn`, or there is a `tool_use` in the same turn. Your continuation request after a pause falls under the first, so it has to keep the advisor in `tools`.

Once nothing is pending, this particular 400 no longer applies. Removal is still an edit to `tools` that invalidates existing thinking blocks, though, and that can produce its own 400 where the history-editing check is enforced. Removing the advisor only in new conversations avoids both errors.